A developer building a garden center chatbot always reads the first piece of Claude's reply as its reasoning. The code works for most questions, then fails on a simple one where the first piece is something else.

This is expected with adaptive thinking on the Claude API, for example with claude-opus-5-6 and `thinking={"type": "adaptive", "display": "summarized"}`. In a response that contains a tool call, the thinking block, which holds Claude's reasoning, comes first when it exists. Claude can leave it out when the next step is obvious, so code cannot count on one being there.

The fix in Python is to check the type of each block and not its position:

```python
for block in response.content:
    if block.type == "thinking" and block.thinking:
        print(block.thinking)
```

With this loop, a response without thinking prints nothing here and raises no error.